Bettina runs Claude Code for a manufacturing company on Microsoft Foundry, where her team named its Opus deployment `plant-opus-east`. The model menu shows that string to engineers. She mapped the deployment to an Anthropic model ID in settings, and the row didn't change.

On Microsoft Foundry, deployment names are user-defined, so Claude Code never recognizes a pinned model ID there. That holds whether or not a `modelOverrides` entry, which maps Anthropic model IDs to provider strings, points to the deployment. The `/model` picker row shows the deployment name by default.

To show a clearer label, Bettina sets the `_NAME` companion variable, which takes effect on Foundry:

```bash
export ANTHROPIC_DEFAULT_OPUS_MODEL='plant-opus-east'
export ANTHROPIC_DEFAULT_OPUS_MODEL_NAME='Opus 4.8 on Foundry'
```

The picker then uses her display name for the pinned Opus model instead of the deployment name.